The MCP Financial Services Interest Group (FSIG) runs its meetings on a lightweight, community-driven agenda and does not use fixed time allocations. Recurring prompts may include introductions and ways to get involved, shared problems, existing approaches using Model Context Protocol (MCP) primitives, relevant Working Group and Interest Group work, and follow-ups.